**On the train with only a phone**

A real estate agent commuting to a showing opens a listing one-pager in Claude on her phone. She wants to drag the logo a little to the left and give a colleague access, but she can't find a way to do either.

The one-pager is an artifact, an output such as a design, deck or doc created with Claude, and some actions depend on the device. Editing an artifact directly, commenting on it and changing its sharing happen on desktop or web. On mobile, she can ask for an artifact in any conversation and open it full screen in the Artifacts tab.

So on the train she can review the one-pager or ask Claude for a new one. Moving the logo by hand and adding her colleague wait until she is at her laptop.